The manager of a retail pricing project points out that the privacy team already finished its data review. Why, she asks, should her automated pricing system go through a second one?

The `aia-generation` skill in the ai-governance-legal plugin of Anthropic's anthropics/claude-for-legal repository draws the line between the two. A PIA, the privacy review, asks whether personal data is handled lawfully. An AI impact assessment (AIA) asks whether the AI system is designed and deployed responsibly. Because the questions differ, the skill states that the two often need to happen in parallel and are not substitutes. A completed PIA therefore does not replace the AIA for her project. The reverse also holds: when the skill produces an AIA, its output includes handoff flags, one of which is for a privacy PIA.